An office manager at a plumbing supply company has been asked to get the staff comfortable with AI. His main worry is that people will accept whatever the tool produces without checking it, and generic training aimed at big corporations does not match how his shop runs.

The AI Fluency for Small Businesses course addresses both points. Anthropic created it with PayPal and released it alongside the launch of Claude for Small Business, its Claude Cowork plugin for back-office work. The course focuses on the workflows, tools and broader needs of small business owners. According to Lina Ochman, Anthropic's Head of U.S. SMB, writing on September 10, 2026, it also gives tactical guidance on building discernment about AI outputs, which matters because owners often had to learn to validate results and not take them at face value.